**We run deep-research jobs on Claude Opus 5.5 at default effort. What quality do we give up if we hurry the agent?**

About four points out of 100 on the closest benchmark. Anthropic tested DRACO, which has 100 research tasks across 10 domains, graded against expert rubrics on a 0 to 100 scale. A single Claude Opus 5.5 agent ran at `medium` effort, the model's default, on September 24, 2026, with and without two changes: a sentence saying time matters and an elapsed-time clock like `[elapsed 252s]`. With the changes, the score fell 4.1 points (95% interval 2.9 to 5.2 lower). In return, the typical task (the median of per-task ratios) took 47% less time and cost 60% less. Average cost per task dropped from $1.13 USD to $0.44 USD.